It is the middle of the month, and a finance partner at a hotel group needs to know whether each brand's advertising will land on budget. She cares about brands spending too fast and about those spending too slowly.

Windsor.ai for Paid Media, a Claude marketplace plugin made by Windsor.ai, answers this with one command:

```
/pacing
```

The command shows month-to-date ad spend against budget for every connected account, client or brand. It also identifies the ones projected to over-spend or under-spend. For the hotel group, that means a view of what each connected brand has spent so far this month compared with its budget, along with the brands that are projected to miss in either direction.